The help desk keeps hearing that Claude's edits in Excel "sometimes just fail." Julian wants to sort the failures by cause.

Claude for M365 traces on a custom OpenTelemetry collector can do this, for Claude Enterprise organizations and direct-provider deployments on Amazon Bedrock, Google Cloud Vertex AI, Microsoft Foundry, or an LLM gateway. On each `agent.tool_execution` span, `tool.success` is a boolean and `tool.error_type` classifies a failure.

`tool.office_error_code` adds the error code from Microsoft's Office.js API. It is set mainly on failed calls of `execute_office_js`, the tool that runs a script Claude wrote, with values such as `PropertyNotLoaded` or `InvalidArgument`. Unrecognized codes become `other`. The attribute is absent when the error has no such code, as with a JavaScript error in the script. One value, `blob_not_found`, is the add-in's own code, for a script that tried to attach an image but had none.